A person who wants Claude to search clinical trials and analyze endpoints on their own account starts in Settings, under Connectors. There the individual user locates the entry named "ClinicalTrials.gov" and clicks "Connect". The path Settings > Connectors, followed by that one click, is how an individual Claude user turns on the ClinicalTrials.gov connector.